**Q: Am I right that crm-autopilot can't delete Salesforce records, and that it only has whatever access I have?**

Yes on both counts. The `crm-autopilot` skill in Anthropic's small-business plugin works through Salesforce's Headless 360 server, and there is no delete operation. The server's `dispatch` tool, which the skill uses for writes, runs as the signed-in user with that user's access.

The skill also keeps reads and writes apart. It tells Claude to use `dispatch_readonly` for any Salesforce read and to reserve `dispatch` for the one write that the business owner approved. A lookup of a contact, for example, goes through `dispatch_readonly`, while logging an approved call goes through `dispatch`.